**Agent deployment events in the compliance activity feed**

The Claude API endpoint `GET /v1/compliance/activities` returns a paginated list of compliance activities for the authenticated tenant. The tenant is the caller's parent organization, or the organization itself when it has no parent. Each activity is a record of one event, and its `type` value says what happened.

Seven activity types cover the lifecycle of an agent deployment on the API platform:

| `type` | What happened to the deployment |
|---|---|
| `platform_agent_deployment_created` | It was created. |
| `platform_agent_deployment_updated` | It was updated. |
| `platform_agent_deployment_paused` | It was paused. |
| `platform_agent_deployment_unpaused` | It was resumed. |
| `platform_agent_deployment_run_triggered` | It was run on demand. |
| `platform_agent_deployment_archived` | It was archived. |
| `platform_agent_deployment_deleted` | It was deleted from the API platform. |

All seven objects share one shape. The required string `deployment_id` identifies the affected deployment and looks like "depl_01HX...". Because every one of these activities carries it, `deployment_id` is the field that ties the events of a single deployment together.

The other required field is `actor`. It holds one of twelve object kinds, among them `APIActor`, `UserActor` and `UnauthenticatedUserActor`.

The remaining common fields are optional. `id` and `created_at` are optional strings. `organization_id` and `organization_uuid` are optional too, and either one can also be null. Agent session activities such as `platform_agent_session_created` use the same `actor`, `id`, `created_at` and organization fields, with a `session_id` in place of `deployment_id`.